**Q: If I give the hiring-review skill an offer for someone outside the US, will it flag that the at-will clause is missing?**

It is written not to. The hiring-review skill in Anthropic's employment-legal plugin tells Claude to check for at-will language, which says either party can terminate without cause or notice, only if the jurisdiction is the US. For any other jurisdiction the skill substitutes a different set of checks. Claude is told to look at the notice period and whether it meets the statutory minimum, the written-statement particulars that the jurisdiction requires, the probation period terms and whether they comply with local rules, and any mandatory clauses specific to that jurisdiction.